**Q: I deduplicate dropped thinking blocks by the `path` in each `input_transformations` entry. My totals jump whenever our client compacts history. Why?**

Paths are positions, and they shift whenever history is truncated or compacted. The same block then appears at a new index and gets counted again.

On Claude API models with preserved thinking (Claude Fable 5.1, for example), `drop_block` mode drops thinking blocks whose earlier conversation no longer matches and reports them in `input_transformations`. To identify each one reliably, resolve the entry's `path` to the actual block in the request body you sent, then use the block's own content as the key: `signature` for a `thinking` block, `data` for a `redacted_thinking` block. Those keys follow the block to its new position, so each lost block counts once per conversation.